An organization that has not given users access to the store might expect to change that before rolling out Claude in Outlook. No change is needed. Outlook add-ins fall outside the setting for user access to the Office Store (renamed Microsoft Marketplace), according to Microsoft, so an admin can deploy Claude for Outlook without turning it on.